**Why a demand draft may contain `[SME VERIFY]` flags**

An inline `[SME VERIFY: [specific question]]` marker in a demand-letter draft shows that the section depends on a strategic question nobody answered at intake. It appears when the intake's block on leverage, BATNA, tone and privilege filters was recorded as `strategic_block: skipped` or `partial` and the user chose to continue, accepting generic strategic sections. The alternative offered was to finish the block with `/demand-intake [slug] --resume-strategic`. This choice is presented ahead of the pre-draft checklist by `demand-draft`, a skill in Anthropic's litigation-legal plugin in the claude-for-legal repository.